Marcus runs a small fitness app. His testers judge the assistant's workout plans using notes he wrote, such as "must include 50 or more reps of pulling leg exercises." He wants to automate the judging but assumes he must write a new test set first.

He can keep what he has. In the Claude Cookbook recipe "Building evals" (March 3, 2024), model-based grading, where Claude scores the outputs, uses the same open-ended questions and the same completions that human graders reviewed. Each question carries a "golden answer", which for open-ended tasks is written as instructions on what a correct response must contain. That text goes to the Claude grader as the rubric. In the recipe's Python code, the grading function forwards the golden answer straight into the rubric slot:

```python
messages = build_grader_prompt(output, golden_answer)
```

The function is declared as `build_grader_prompt(answer, rubric)`, so Marcus's tester notes become the grading criteria.